A solo developer is choosing a Claude model for a plant-identification app's care tips. Her organization is on the Claude API's Start tier, and she expects many short calls.

The standard Start limits are requests (RPM), input tokens (ITPM), and output tokens (OTPM) per minute:

| Models | RPM | ITPM | OTPM |
| --- | --- | --- | --- |
| Claude Opus 5.6/5.5, Sonnet 5.6/5.5, Haiku 5.5 | 4,000 | 2,000,000 | 400,000 |
| Claude Opus 5, Opus 4.x, Sonnet 5, Sonnet 4.6, Haiku 4.5 | 1,000 | 2,000,000 | 400,000 |
| Claude Fable 5.2, Fable 5.1/5 | 4,000 | 500,000 | 100,000 |

Each comma-separated entry has its own limits, and models joined by a slash share theirs. Opus 4.x pools Opus 4.8, 4.7, 4.6, and 4.5. For many short calls, Claude Haiku 5.5 allows four times the requests of Claude Haiku 4.5 with identical token limits.